A manufacturer's support engineer checks a supplier channel in Slack where Claude won't reply. The member list shows no guest accounts, so she rules out the guest setting and looks elsewhere.

That setting should stay a suspect. In the Claude Tag API (beta, Claude Enterprise organizations only), `guest_policy` normally governs Claude while a Slack guest is in the channel. Shared channels are an exception: where a channel is shared through Slack Connect or across an Enterprise Grid, the policy's guest restrictions can take effect with no guest present.

To see the policy in force, she reads the channel with `include_inherited` set to `true`, which never returns `null` for `guest_policy`. A value of `{"type": "restrict"}`, also the default when no level sets it, is the policy under which Claude doesn't answer. The `sources` field tells her which level supplied it.